**Ticket: trivia job prints nothing, and its key names no workspace**

**Component.** Ruby job using the Anthropic Ruby SDK (`anthropic` gem) with Claude Opus 5.6.

**Context.** The job is handed one specific API key by its caller, so it uses `api_key:`. That is the only situation the argument is meant for. Keys should not otherwise be hardcoded, and local development should use `Anthropic::Client.new` with no arguments.

**Defect 1: silent output.** The print loop reads:

```ruby
message.content.each do |block|
  puts block.text if block.type == "text"
end
```

`block.type` is a Symbol, so the test against the String `"text"` is never true. One proposal was to delete the condition. It was rejected because `.text` raises NoMethodError on any entry that isn't a TextBlock, such as a ThinkingBlock or a ToolUseBlock. The comparison must be with `:text`.

**Defect 2: missing workspace.** The caller will soon supply a key that isn't scoped to a single workspace. Such a key must name a workspace, by passing `workspace_id: "wrkspc_..."` on each `create` call.

**Resolution.**

```ruby
client = Anthropic::Client.new(api_key: injected_key)

message = client.messages.create(
  model: :"claude-opus-5-6",
  max_tokens: 16000,
  workspace_id: "wrkspc_...",
  messages: [
    { role: "user", content: "What is the capital of France?" }
  ]
)

message.content.each do |block|
  puts block.text if block.type == :text
end
```

Here `injected_key` is the variable holding the key that the caller provides.

**Follow-up.** Search the job for other `create` calls, since every one made with the unscoped key needs the workspace ID.